# A conversation before the first manual stop

Two administrators of a self-hosted Claude Managed Agents server talked through what happens ahead of any stop command.

**Ravi:** A colleague on another team wants to run this too. How do they get it?

**Lena:** They ask their Anthropic account team. Someone whose Claude Console organization already has access signs in to the Console and switches to that organization.

**Ravi:** We can pause agents. Why would I ever kill a sandbox myself?

**Lena:** Compromised code can freeze its worker and go on running with the sandbox's network access. So there are two triggers. One is that you suspect a compromise. The other is a session that's still `pausing` after a minute.

**Ravi:** What do I need in hand?

**Lena:** An administrator's credential and a terminal, set up the way you would for pausing an agent. You still pause first. Pause the session's own agent, which might be a coordinator. Skip that, and a new sandbox can repeat the tool call.

**Ravi:** Do I lose anything by stopping it?

**Lena:** Memory edits that the worker hasn't uploaded are lost. If the session has already ended, stopping its sandbox can delete its files. On Kubernetes, `/workspace` can go away with a pod that shows `Terminating`.

**Ravi:** Then I'll always copy the files first.

**Lena:** Make that choice case by case. The sandbox's code keeps running while you copy, so a copy gives suspect code more time. Weigh the files against that, and decide before you run the stop.